**Getting Claude to catch its own mistakes**

*Claude's code and arithmetic are mostly right, but slips get through. Any simple prompt fix?*

Ask for a self-check at the end of the prompt. For current models (Claude 4.6 and later, and Claude Haiku 4.5), Anthropic suggests appending an instruction in this form:

```text
Before you finish, verify your answer against [test criteria].
```

Replace the bracketed part with the criteria that a correct answer must meet, such as the inputs a function has to handle. The technique catches errors reliably, and coding and math benefit especially. Check which model you are calling first, though. Claude Opus 5 verifies its work well unprompted, and on that model these instructions can cause over-verification that adds tokens and latency, so remove them there.